The head of operations at a software startup maintains a wiki page listing the Claude add-ons that staff should use. Half the company never reads it, and the engineers and the support team have drifted into different setups.

On Team and Enterprise plans, a plugin marketplace does this job. Owners can create plugin marketplaces to distribute curated plugins across the organization, which gives them control over the plugins that users see and use in chat, Claude Cowork, and Claude Code. For Claude Code, this covers users who sign in to it with their Claude account. Each plugin gets one of four preferences: Installed by default, Available to install, Required, or Not available. She needs to be an owner, or ask one, to create the marketplace and choose a preference for each plugin.